Reading from an ad platform and writing to it are split into different tools in one Claude marketplace plugin. For Microsoft Advertising (Bing Ads), the pair is `bing_ads_read` and `bing_ads_write`, and the matching pair for Google Ads is `google_ads_read` and `google_ads_write`. All four appear in the tool list of Adspirer Search Ads, a paid search agent.